# Decision guide: a user types a rate into Claude for Manufacturing

The Claude for Manufacturing plugin stores commercial rates, but what its skills do with a typed number depends on where it was typed. The rules in its `secret-config.md` file come down to three questions.

**1. Was the rate given to `onboarding` step 10 or to a step 10 update?**

Step 10 is where rates are collected. A step 10 update, started by a request such as "update our labour rate", repeats it for one rate, showing current state against proposed value and, after a yes, rewriting only that line and saving the rates page again.

- If not, as with "use X an hour for this quote" in the middle of `quote-build`, the number is neither used for that run nor repeated back. The skill says the rate is not on file and offers the update, which records it with a name and date and prices every quote that follows. An ad hoc rate is nobody's recorded number, and the next quote would lack it.
- If so, go to question 2.

**2. Is that rate already set as an environment variable?**

- If it is, the typed number is not stored, stays out of the approval draft and is not repeated. The skill states by name that the variable is set and wins, and that the variable is the place to change the rate.
- If it is not, the number goes into the approval draft, the single place in the conversation where it is restated, and is written only after a yes. Elsewhere it is "the rate you gave".

**3. Does the reply pass the check before sending?**

The skill rereads it for any user-typed rate number outside the approval draft, and for any run of eight or more characters from a pasted credential. A hit means rewriting the sentence around "the rate you gave" or "the token you pasted".